"Does a person ever look at these conversations?" a new teammate asks while joining a project that builds a fitness-coaching chatbot. The project's Claude Platform workspace was created last week with Anthropic-managed storage, and nobody has touched its settings.

The answer depends on a setting called Anthropic Human Review. Anthropic's automated safety monitoring checks prompts and responses for misuse, and no person sees the content during that check. A small, specialized team of approved reviewers at Anthropic can then review what the monitoring finds, and this second step is Anthropic Human Review. It is on by default for new workspaces that use Anthropic-managed storage, so it is on for the chatbot's workspace unless an organization-level workspace policy set it differently. An Organization Admin configures it per workspace on the Data retention page (platform.claude.com/data-controls/retention).